Jonas compares two agent configurations back to back with prompt caching on. Whichever one he runs second looks cheaper, and swapping the order flips the winner. Both share a system prompt, so the second run reuses what the first one cached.

A fair cost comparison on the Claude API needs each variant to start with a cold cache. The Claude Cookbook's cost optimization notebook (August 9, 2026) did this by prepending a per-variant nonce, a unique string made of a tag plus `time.time_ns()`, to the system prompt. In the Python SDK:

```python
prefix = f"({tag} {time.time_ns()})\n\n"
r = client.messages.create(
    model=MODEL,
    max_tokens=2048,
    system=prefix + SYSTEM_PROMPT,
    messages=messages,
    cache_control={"type": "ephemeral"},
)
```

The prefix is built once per variant run and reused on every turn, so caching still works within that run.